Rotating the key material of a customer-managed key (CMEK) needs no change in the Claude Console, as long as the rotation happens within the same key. The CMEK is the key you hold in your own key management service and attach to a workspace so that Anthropic encrypts your data with it. You get access through Enterprise Frontier Safeguards, which is in beta, or through Enterprise Data Controls.